**Q: We run Claude Opus 5.5 at `high` effort instead of the default. Does that change the math on refreshing the 5-minute cache versus buying the 1-hour one?**

A little. In September 2026, Anthropic measured keep-alive requests (`max_tokens: 1` calls that refresh the 5-minute prompt cache) on Claude Opus 5.5 at both levels. With 5% and 10% of turns paused, they cost 8% to 13% less than the 1-hour cache at the default `medium`, and 10% to 18% less at `high`. Removing between-session noise gives about 10% to 15%.

Pause pattern matters more than effort. With a pause before every turn, keep-alives cost more than the 1-hour cache: 4% to 6% more at 6 minutes, 9% to 10% at 20 minutes, and 56% to 58% at 45 minutes.